# How far reads can be restricted in Claude Code cloud sessions

Hana oversees source code for a fintech team and asks whether she can guarantee that remote agent tasks see only certain codebases. For Claude Code cloud sessions, she cannot get a full guarantee: Anthropic's enterprise guide to securing coding agents says there is no full lock on what these sessions can read.

Partial controls exist. As a baseline, the same Read deny rules used for local sessions apply, blocking reads of sensitive paths. Limiting the Claude GitHub App to approved repositories controls which repositories sessions can clone and push to. One path stays open even then: developers can still upload a local repository from the terminal, so the GitHub App restriction does not cover everything that can enter a session.